**Q: What does `ofGitHubRepository` actually do? It turned up in a Claude Managed Agents Java project I inherited.**

`SessionCreateParams.Resource.ofGitHubRepository(...)` is a factory method in the Anthropic Java SDK's beta Managed Agents API. It accepts a `BetaManagedAgentsGitHubRepositoryResourceParams`, the object holding a repository's URL, mount path and token, and turns it into a session resource. You'll see it where several repositories for one session are gathered into a `java.util.List` using `List.of(...)`:

```java
import java.util.List;

var frontend = SessionCreateParams.Resource.ofGitHubRepository(
    BetaManagedAgentsGitHubRepositoryResourceParams.builder()
        .url("https://github.com/org/frontend")
        .mountPath("/workspace/frontend")
        .authorizationToken("ghp_your_github_token")
        .build());
var backend = SessionCreateParams.Resource.ofGitHubRepository(
    BetaManagedAgentsGitHubRepositoryResourceParams.builder()
        .url("https://github.com/org/backend")
        .mountPath("/workspace/backend")
        .authorizationToken("ghp_your_github_token")
        .build());

var resources = List.of(frontend, backend);
```

When a single repository is mounted, the params can go straight into `.addResource(...)` on `SessionCreateParams.builder()` without this wrapper.